**Two checks that block a cross-session send**

A link placed at a session's socket path could steer a message to an endpoint that session never created, so Claude Code won't deliver through it and reports `Refusing to send: reply target is a symlink`. If that keeps happening with the same session, find its socket path in the `Peer address` row of `/status` and work out what put a link there. A different failure occurs when Claude Code can't examine the target path, for instance when reading it hits a permission error; the wording then is `cannot vet reply target`.